Explaining the strategic rationale in investment banking materials can start from synergies ("Synergy potential of $Xm from [specific sources]"), from value creation ("Attractive value creation opportunity through...") or from fit ("Compelling strategic fit driven by..."). All three openings are preferred phrasing patterns in the IB Terminology Reference, the terminology file of the ib-check-deck skill within the pitch-agent plugin of Anthropic's anthropics/financial-services repository.